**`continue: false` at pickup stops rather than drops**

`continue: false` in a `UserPromptSubmit` hook's output changes what happens to a message that Claude Code picks up while a turn is running. In the TypeScript Agent SDK the message is stopped instead of dropped, even when the output also has `decision: "block"`. A prompt hook that answers `ok: false` without `continueOnBlock: true` has the same effect. The stopped message waits for its own turn, you receive a result for it, and its text remains in the conversation, so Claude sees it on the next turn.

```json
{ "decision": "block", "continue": false }
```